**A typo in a model chosen from a Remote Control device**

Suppose `claud-sonnet-5` arrives from a device connected to Claude Code through Remote Control. The string isn't a model alias, isn't among the models Claude Code lists or the user configured, and doesn't begin with `claude-`. From v2.1.260, a local check catches any string that misses all of those categories and answers with the "is not a recognized model id" error. Earlier versions left Remote Control picks out of the check: the unrecognized value was applied, and the failure came on the following request.